The `input_examples` row in the Tool definition properties table, part of the Claude tool reference, lists which kinds of tools accept example inputs. `input_examples` is the optional array of example input objects on a Claude API tool definition. User-defined tools, which have their own `name`, `description` and `input_schema`, accept it. Anthropic-schema client tools, which are declared by a date-versioned `type`, are mixed: some accept the field and some don't, so the row is the place to confirm.